A support desk lets its agent call the desk's own refund function, and some calls need a supervisor's approval first. In Claude Managed Agents (beta), each `agent.custom_tool_use` event carries `evaluated_permission`. Run the tool on `allow`. On `ask`, send the decision first and run only if approved. For any other value, don't run it. In this Python SDK handler, `approved_by_user` and `call_tool` are the desk's own functions:

```python
match event.evaluated_permission:
    case "allow":
        allowed = True
    case "ask":
        allowed = approved_by_user(event.name, event.input)
        client.beta.sessions.events.send(session_id, events=[{
            "type": "user.tool_confirmation",
            "tool_use_id": event.id,
            "result": "allow" if allowed else "deny",
        }])
    case _:
        allowed = False
if allowed:
    result = call_tool(event.name, event.input)
    client.beta.sessions.events.send(session_id, events=[{
        "type": "user.custom_tool_result",
        "custom_tool_use_id": event.id,
        "content": [{"type": "text", "text": result}],
    }])
```

The event's `id` goes in `tool_use_id` for the confirmation and in `custom_tool_use_id` for the result.